In a city-transit app, one Claude model classifies rider feedback and another drafts service alerts, both from a single workspace. The developer added an if-statement on the model name, expecting the workspace's new data-handling setup to affect only the alert-drafting model.

Enterprise Frontier Safeguards (EFS), in beta, doesn't work by model. On Claude Platform, it applies to every request to every model in a workspace where it is enabled, including models that don't require data retention. One workspace can't use EFS for some models and skip it for others, so the feedback classifier is under EFS too. To use EFS for only part of the traffic, the developer needs separate workspaces, one with EFS and one without. The app then chooses the workspace for each request by API key or workspace ID.